Filling in `"sub": "104892101234567890123"` under `match.claims` of an Anthropic federation rule requires the real numeric unique ID of your Google service account, entered as a string. The rule uses it to decide which Google Cloud workload may exchange tokens for Claude API access under Workload Identity Federation. You get the ID from the gcloud CLI by describing the account and asking for its `uniqueId`:

```bash
gcloud iam service-accounts describe inference-worker@my-project.iam.gserviceaccount.com --format='value(uniqueId)'
```